**Weighing an experimental Claude capability before depending on it**

A team that plans to build on a new Claude model capability before it reaches the standard Claude API has several risks to check. The capability might not be offered in every region, and it might carry its own pricing or rate limits. Breaking changes are possible, although they come with notice, and deprecation or removal is possible too. These conditions apply to beta features, and a request gains access to such a feature by sending a beta header.